**Q: Are the Outcomes events in Claude Managed Agents generally available, or do I need a beta flag in the Python SDK?**

They are in beta. The `user.define_outcome` event, which gives a session its deliverable description and grading rubric, and the `span.outcome_evaluation_*` events, the outcome-evaluation span types, both belong to the Managed Agents beta. The Claude Cookbook Outcomes guide (May 3, 2026) defines the beta identifier once and passes `betas=BETAS` to both `client.beta.agents.create` and `client.beta.sessions.create`. In this excerpt, `writer` and `env` are an agent and an environment created earlier:

```python
import anthropic

BETAS = ["managed-agents-2026-04-01"]
client = anthropic.Anthropic()

session = client.beta.sessions.create(
    agent={"type": "agent", "id": writer.id, "version": writer.version},
    environment_id=env.id,
    title="Brief: EV fast-charging unit economics",
    betas=BETAS,
)
```